**Exposing the JSON-RPC method in a header**

Every request and every notification POSTed over the Streamable HTTP transport of the Model Context Protocol (MCP) has to repeat its JSON-RPC `method` value in the HTTP headers, according to SEP-2243 (created 2026-02-04). Notifications get no exemption. The header that carries this copy is `Mcp-Method`, so a body with `"method": "notifications/initialized"` travels with the following line:

```http
Mcp-Method: notifications/initialized
```